**Q: I found a file called RUNBOOK.md in the ui-toolkit skill folder of the Zoom plugin for Claude. What is it for, and when should I open it?**

That file, `skills/ui-toolkit/RUNBOOK.md`, is the UI Toolkit 5-Minute Preflight Runbook. It ships in the partner-built Zoom plugin in the anthropics/knowledge-work-plugins repository, a Claude plugin for planning, building and debugging Zoom integrations. Open it before deep debugging. It is a checklist designed to catch the most common Zoom UI Toolkit failures quickly. Its checks cover the token source, basic config, framework constraints, CSS and lifecycle, and deployment paths. After those come quick probes, a fast decision tree and a guardrail for choosing between the UI Toolkit and the raw Video SDK.